The build-guide skill in Anthropic's legal-clinic plugin gives supervising attorneys a checklist for a practice-area guide. It asks what a student must know before touching a case (ethics rules, confidentiality, their scope of authority) and which 3–5 mistakes students most commonly make, along with how the skill should catch them. It asks when supervisor sign-off is required, what reading level client communications need, and which local rules, forms or deadlines every student should know. Finally, it asks when the skill should teach versus do, with a default that can be overridden per document type.